**When a plugin folder is ignored, and how agent names resolve**

A Claude Code plugin's default component folder, `commands/` for instance, is silently ignored when `plugin.json` sets the matching key. Starting with release 2.1.140, that situation produces a warning visible in three places:

```
/doctor
claude plugin list
/plugin
```

Differences in letter case or separators also stopped blocking agent matches in 2.1.140, so `"Code Reviewer"` resolves to `code-reviewer`. This looser matching applies to the Agent tool's `subagent_type`.